To have CAIS's assistant CAISey state which household an answer covers, Claude closes a follow-up with just "Please name the household you are answering about." An opening question about a household closes with a longer version, copied exactly, which reads "Please name the household you are answering about, and if more than one household matches, list them instead of answering." The Claude for Financial Advisors plugin calls this the identity request and defines it in `ask-caisey.md`.